**Briefing: Enterprise-managed auth for Claude Team and Enterprise accounts**

Enterprise-managed auth is an Anthropic feature for organizations that use Claude on a Team or Enterprise account. It lets the organization provision MCP connectors for the whole account through its IdP.

Two abbreviations appear in that description. MCP stands for Model Context Protocol, and MCP connectors are the items that the feature provisions. IdP stands for identity provider, and the organization's own IdP is the channel through which the provisioning happens.

The scope of the feature is the entire account. Anthropic's waitlist page on claude.com states it in one sentence: "Provision MCP connectors for your whole Team or Enterprise account through your IdP." Team and Enterprise are the two account types named there.

As for status, enterprise-managed auth is in beta, and entry to the beta runs through a waitlist. The form is at https://claude.com/form/ema-waitlist, under the heading "Join the waitlist for enterprise-managed auth". Its instruction to interested organizations reads, "Fill this out to join the beta."